A help-desk technician at a logistics firm has two tickets. Both come from staff who launch Claude Code through an app that supplies its own tool server. In the first, Claude Code starts, but plugins passed at launch are missing. In the second, the app's server is refused although its name was approved.

Both match how `allowedMcpConfigFlagServers` works. This managed setting (Claude Code v2.1.359 or later) names the MCP servers an app may pass with `--mcp-config` while `disableSideloadFlags` is on.

The first ticket is expected behavior: when the app passes a listed server, Claude Code skips any plugins passed with the `--plugin-dir` flag. For the second, the technician checks whether the machine has a deployed `managed-mcp.json` file. When that file is deployed, Claude Code still rejects the app's `--mcp-config` servers, whatever names appear in `allowedMcpConfigFlagServers`.